**Four mistaken beliefs about evaluating an agent on the Claude API**

**"Reusing the workspace between trials only saves time."** Leftovers change scores. Files, database rows, git history, env vars and cached results from an earlier trial can hand the agent hints, carry one case's side effects into another case's score, and make results depend on run order. Each case, and each repetition of it, should start from a fresh environment.

**"If every variant fails a case, the case is simply hard."** The environment may be incomplete. When all prompts and models fail because a package was never installed, the case measures the environment. Confirm that the required dependencies and fixtures exist and that services are reachable. An obstacle that the task's author placed on purpose is a different matter, so distinguish it from an accidental gap.

**"A low score means the model cannot do the task."** The scaffold, meaning the tools, limits and templates around the model, may be responsible. A missing tool, a tight step budget, a retry policy that quits early and a template that drops context all resemble a capability gap. Where practical, change the scaffold with the model held fixed, or the reverse, and see which change moves the score.

**"A good score proves that the pipeline ran."** That depends on the grader. Take an agent that searches a repository for broken links, where "none found" is often correct. If the grader assigns one label to both "no answer" and "negative answer", a runner that errors on every input scores the same as an agent that checked every repository carefully and found nothing.